A newly hired attorney finishes marking up a vendor contract and does not know whose sign-off it needs.

In Anthropic's claude-for-legal repository, Step 5 of the commercial-legal plugin's vendor-agreement-review skill handles routing. Claude is told to check the escalation matrix in `~/.claude/plugins/config/claude-for-legal/commercial-legal/CLAUDE.md` against the contract's dollar value, the presence of any critical issues, and automatic-escalation triggers such as unlimited liability or IP assignment. It then states clearly who must approve, using this template:

```markdown
## Approval routing

Based on [dollar value / issue severity], this agreement requires:

- [ ] **[Name/role]** approval — [reason]
- [ ] **Business owner sign-off** on [specific commercial term they should weigh in on]

**Recommended next step:** [Send redlines to counterparty | Escalate to GC before
responding | Get business input on commercial term X before legal responds]
```

The attorney gets a named approver, a reason and one recommended next step.